**Quick list, please: when does the QuickDesign skill tell Claude to avoid the `AskUserQuestion` picker?**

The confirmation rules in the QuickDesign skill (quickdesign plugin, anthropics/claude-plugins-community repository) give four cases where Claude should not call `AskUserQuestion`, the tool that shows clickable options:

1. Open-ended approval where the user might type custom feedback, such as "does this banana look right?" about an image edit. Claude uses a normal prose pause.
2. Yes/no questions with no meaningful tradeoff. Claude just asks.
3. Mid-flight progress updates like "Seg 2 done, moving to Seg 3", which are status and not decisions.
4. The Gate 1 plan summary, emitted before paid generation, because the user needs to see all parameters at once and not a 4-option subset.